**Handoff and sitreps (On-Call Kit)**

"Handoff and sitreps" in the ONCALL.md template of Anthropic's On-Call Kit sets two recurring posts. The weekly handoff has a cadence and channel chosen by the team; the template's example cadence is Mondays 8am ET. The morning sitrep (situation report) is optional and off by default. When enabled, it reads `paging-log.md`, `lessons.md` and the open incident records, and it "posts nothing when there is genuinely nothing."